At the last executive review, Darnell presented twenty projects for his company's HR platform, and the first question was why the team was building any of them. For next quarter's planning meeting he wants the reasoning to be visible.

The roadmap-update skill in Anthropic's Product Management plugin describes a Quarterly Themes format for this need. The roadmap is organized around 2-3 themes per quarter. Each theme is a strategic area of investment, and the skill's examples are "Enterprise readiness", "Activation improvements" and "Platform extensibility". The specific initiatives planned are listed under each theme, and themes should map to company or team OKRs (Objectives and Key Results). The skill says this format makes it easy to explain why the team is building what it is building, and recommends it for showing strategic alignment, for planning meetings and for executive communication.